To have future forecasts follow your standards, spend a few minutes of conversation giving Claude your own rules, for instance how sensitive each scenario should be and how the memo is laid out. Claude can package that work for reuse when you say "Make what we've done in this task so far into a skill called /forecast-scenarios." Check the result and save it yourself if Claude has not; you then have a custom skill named /forecast-scenarios.